A tech lead at an accounting firm reviews agent transcripts. His local function is invoked with keyword arguments, yet the script that Claude wrote awaits a function of the same name and passes it a dict. He suspects a bug.

The two forms coexist in programmatic tool calling (PTC), the Claude API feature that lets Claude's code call a developer's tools from the code execution environment (beta messages API, `advanced-tool-use-2025-11-20`). In the Claude Cookbook's tutorial of November 24, 2025, the code that `claude-sonnet-4-6` wrote called the tools as async Python functions that took a single dict of inputs and returned a JSON string:

```python
team_members_json = await get_team_members({'department': 'engineering'})
team_members = json.loads(team_members_json)
```

That call reached the client as a `tool_use` block, which the client ran with `tool_functions[tool_name](**tool_input)`. A tool becomes callable from code once its definition has `"code_execution_20250825"` in `allowed_callers`. Only tools that are safe for programmatic or repeated execution should be opted in.